An app on the Zoom Meeting SDK for Windows tracks where Smart Summary (AI-generated meeting summaries) stands through four state callbacks, shown in the Zoom plugin's example in Anthropic's knowledge-work-plugins repository. An active summary is reported by `onSmartSummaryStateStarted`. A feature that is enabled and ready to start is reported by `onSmartSummaryStateEnabledButNotStarted`. One that is supported but still needs enabling is reported by `onSmartSummaryStateSupportedButDisabled`. When the meeting lacks support altogether, possibly because the account doesn't have the feature enabled, the callback is `onSmartSummaryStateNotSupported()`.